**Q: Can't I just tell Claude Cowork "make some content from this webinar" and let it figure out the rest? Listing formats feels like overkill.**

Listing them is what tells the skill which channels to write for. A skill here is something like `/draft-content` from the Marketing plugin, which applies channel-specific formatting. When the prompt says "blog post, LinkedIn thread, three social posts," one insight from the webinar gets shaped differently for each destination. For the blog it becomes, for example, a 1,000-word article with H2 headings. For LinkedIn it becomes a seven-part thread that leads with a hook. Name every output format you want in the prompt.